**Regional accounts and the right API host**

A Datadog key works only against the Datadog site its account lives on, so an account on `api.datadoghq.eu` needs that host, not `api.datadoghq.com`. When connecting such a service so Claude can use it from Slack, compare the host already filled in with the account's region before saving, and swap out a mismatched value so that only the correct host remains. The value comes from the default that some services prefill under **Allowed websites** in a Claude Tag connect form.